**`processing_status` on a Message Batch**

In the Claude Message Batches API, which processes many Messages requests asynchronously, every Message Batch carries a `processing_status` field that reports the stage the batch has reached. A newly created batch shows `in_progress`. The value updates to `ended` once all the requests in the batch have finished processing, and at that point the results are ready. The field describes the batch as a whole, so `ended` appears only after the last request is done.